**Design note: the threat-model stage of a Claude Agent SDK vulnerability agent**

*Scope.* This note covers the first stage of the vulnerability detection agent in the Claude Cookbook (April 2026, Python SDK, `claude-opus-4-7`).

*Why a threat model comes first.* The design separates two ideas. A threat, such as "attacker achieves memory corruption via untrusted file parsing", survives a patch. A vulnerability, such as "line 31 doesn't bounds-check len", disappears once that line is fixed. The later find loop hunts vulnerabilities. The threat model directs that hunt and tells the triage stage how to score the results.

*Structure.* The model is built in two turns.

- **Bootstrap:** Claude reads the code with the built-in `Read` tool and drafts the context, assets, entry points and trust boundaries, threats, and open questions that the code cannot answer.
- **Interview:** the application owner answers those questions. Claude refines likelihood and impact, then writes `THREAT_MODEL.md` next to the target.

*Session choice.* Both turns run in one `ClaudeSDKClient` session. The interview turn can therefore see the tool results from the bootstrap turn, and the source code does not have to be sent again.

*Outputs that matter.* On the tutorial's 45-line sample C program both turns are thin, and the value lies in the shape of the output. Two parts of the schema do structural work:

```
## 3. Entry points & trust boundaries
| entry_point | description | trust_boundary | reachable_assets |

## 5. Open questions
```

On a real repository, the entry-points table is what would be divided among parallel find-agents. The open-questions list is the handoff between the turns, since it sets the agenda for the owner interview.